Why would the list of failed cases look different each time an eval is repeated on a Claude app at lower effort? Less effort means shallower thinking, and that shortfall surfaces in whichever cases had little room to spare, not in a fixed set that breaks every time. A team reducing cost with an eval should therefore expect the failures to relocate, confirm the pattern on its own model and eval, and avoid drawing conclusions from single cases. The idea is captured in one line: "shallower thinking fails wherever the margin is thin."